Baseline repeats come before the first change in a `/claude-api hillclimb` search, the Claude API skill command through which Claude Code searches for savings. Repeating the baseline means running the starting configuration more than once, unmodified. The results give the search's adoption gate, the check that decides whether a change is kept, a noise bar. The bar is needed because identical runs of one starting configuration differed by several tasks in Anthropic's tau2-bench retail measurements on earlier models.